World Wide Technology's case for Claude came down to two things, according to Anthropic's case study. The first was the kind of work Claude could take on, acting as an agent across many steps of a task. The second was that the same capability could reach everyone at WWT. Claude Code gave engineers an agent for building software, and Claude gave sellers, sales operations and every other team an agent for their own work. WWT could therefore offer one set of tools and govern access to company data in one place.